**`anthropic_beta_*` and `anthropic_skill`: what each type sets up**

`anthropic_beta_agent` and its sibling types let the Anthropic Terraform provider configure Claude Managed Agents in the workspace that the provider acts in.

- `anthropic_beta_agent`: an agent
- `anthropic_beta_environment`: an environment
- `anthropic_beta_deployment`: a scheduled deployment
- `anthropic_beta_vault`, `anthropic_beta_vault_credential`: authentication with vaults
- `anthropic_beta_memory_store`, `anthropic_beta_memory`: agent memory
- `anthropic_skill`: a skill

Each is created once and lasts across sessions. The seven types containing `beta_` call beta APIs.